# Questions and answers: Claude Opus 5.6 data retention across platforms

**Does the retention rule apply outside the Claude API?**
Yes. Claude Opus 5.6 needs 30-day data retention unless the organization qualifies to use it with zero data retention (ZDR), and that condition follows the model onto cloud platforms. A team there might need to switch retention on.

**Why do requests on Google Cloud return a 403 error?**
On Claude Models on Google Cloud (Google managed), Claude Opus 5.6 requests fail with a 403 until data sharing is turned on. Projects that have approval to use the model with ZDR are exempt from that step.

**Is the error the same on the Claude API?**
No. A Claude API request that misses the retention requirement returns a 400 error.

**An Amazon Bedrock account already has retention enabled for another model. Does that matter?**
It can. Retention that was turned on for one model can apply to Claude Opus 5.6 too. Teams should read about data retention on Amazon Bedrock before switching, including who can use the model in AWS GovCloud (US).

**Which retention arrangements work with the model?**
Organizations on standard data retention see no change, and those under Enterprise Frontier Safeguards ZDR can use Claude Opus 5.6. Every other ZDR arrangement counts as Legacy ZDR, where access is not universal and may depend on approval or accepted terms. Those organizations should confirm their standing before they move traffic.